# Troubleshooting List Federation Rules in the Claude API

These entries cover `GET /v1/organizations/federation_rules`, the Claude API endpoint that lists an organization's federation rules.

**Symptom: the call does not work with an Admin API key.**
Admin API keys are not accepted by this endpoint. It needs an OAuth access token whose scope is `org:admin`. Run `ant auth login --scope org:admin` to get one, or obtain it through a workload identity federation (WIF) rule, and send it as `Authorization: Bearer <token>`.

**Symptom: a rule that was archived is absent from the list.**
The endpoint leaves archived rules out by default, since the boolean query parameter `include_archived` defaults to false. Add `include_archived=true` to the query string to see them.

**Symptom: exactly 20 rules come back, but the organization has more.**
Twenty is the default page size. The optional `limit` parameter changes the number of results per page and accepts values from 1 to 100.

**Symptom: `limit=100` still does not show every rule.**
One page never holds more than 100 results, so the remaining rules are on later pages. Look at `next_page` in the response. When it contains a string, send that string back unchanged as the `page` query parameter. The value is an opaque cursor and not a page number, so do not build or increment it yourself. A null `next_page` means that no more results exist.

This request includes archived rules, uses the largest page size and continues from a saved cursor:

```bash
curl -G https://api.anthropic.com/v1/organizations/federation_rules \
    -H "Authorization: Bearer $ORG_ADMIN_TOKEN" \
    -d include_archived=true \
    -d limit=100 \
    --data-urlencode "page=$NEXT_PAGE"
```